**Can I get timing and token counts for each model call inside a Claude Managed Agents session?**

Yes, through span events. In Claude Managed Agents (beta), span events are observability markers placed around activity so that timing and usage can be tracked. For model inference there is a pair: `span.model_request_start` says that a call has begun, and `span.model_request_end` says that it has completed.

Token counts are on the closing event, in `model_usage`. Java and PHP name that field `modelUsage`, while C# and Go name it `ModelUsage`. A dashboard would therefore treat the start event as the opening boundary of the call and read usage from the end event.